Returning from lunch, a mobile developer finds that Claude Code quit partway through updating her app's dependencies. She had left it approving its own actions, and the last thing shown is this:

```text
Auto mode is unavailable — the server returned no safety verdict for the last 10 responses, so Claude stopped. Send a message to try again, or switch out of auto mode.
```

Auto mode uses a server-side classifier to review Claude's actions, and its answer is the safety verdict. When response after response arrives without one, auto mode can end the turn, which it has done since Claude Code v2.1.280.

The quickest recovery is to type another message, for example asking Claude to carry on with the dependency updates. Claude tries again, and the count of responses without a verdict begins afresh. Her other option is to switch out of auto mode and approve the actions herself.